**We sell the same desktop automation product to customers on Amazon Bedrock and on Google Cloud. For Claude Fable 5.2, do both builds need computer use changes?**

Only the Google Cloud build is forced to change. The rule for Claude Fable 5.2 splits by platform:

- **Amazon Bedrock:** declaring the earlier computer use tool, `computer_20251124`, does not cause a 400 error.
- **Every other platform, Google Cloud included:** `computer_20251124` gets a 400 error, so computer use must move to the toolset, declared as `computer_toolset_20260801`.

If you later add the Claude API, Microsoft Foundry, or Claude Platform on AWS, those deployments fall in the second group. The exception belongs to Amazon Bedrock specifically and doesn't extend to Claude Platform on AWS.